**Q: A teammate says Claude Sonnet 4.6 was just a speed bump with no thinking support and a small context. Is that right?**

No. Anthropic launched Claude Sonnet 4.6 on February 17, 2026 as a balanced model that combined speed and intelligence for everyday tasks. At launch it supported extended thinking, and it also supported a 1M token context window, which was in beta on that date. The release highlighted agentic search as well: Claude Sonnet 4.6 performed better there while consuming fewer tokens. The beta label on the large window was short-lived. On March 13, 2026, the 1M token context window left beta for Claude Sonnet 4.6 at standard pricing, and requests over 200k tokens began working with no beta header.